Across Claude's 5 series, every one of five families can work with filesystem-based packages of instructions, scripts and templates. Haiku contributes `claude-haiku-5-5`. Sonnet adds `claude-sonnet-5`, `claude-sonnet-5-5` and `claude-sonnet-5-6`, and Opus adds `claude-opus-5`, `claude-opus-5-5` and `claude-opus-5-6`. From Mythos come `claude-mythos-5`, `claude-mythos-5-1` and `claude-mythos-5-2`, and from Fable come `claude-fable-5`, `claude-fable-5-1` and `claude-fable-5-2`. The `claude-mythos-preview` model joins them. What all fourteen support is Agent Skills.